**Troubleshooting: background sessions and updates in Claude Code**

Background sessions are Claude Code sessions started with `claude --bg`, from the agent view (`claude agents`), or moved there with `/bg`. Each symptom below matches a change released in May 2026, so the first step is to compare `claude --version` with the version named.

**The reply vanished after I typed `/bg`.** Older versions dropped a response that was in progress. Claude Code 2.1.153 (May 28, 2026) changed `/bg` so that, when run while Claude was responding, the response continued in the background session.

**A session I care about did not survive being idle.** Pin it with `Ctrl+T` in `claude agents`. From 2.1.147 (May 21, 2026), pinned background sessions stayed alive when idle and were restarted in place to apply Claude Code updates. Pinning was not a guarantee: under memory pressure pinned sessions could still be shed, though only after the non-pinned ones.

**On macOS, background agents lost their permissions after an upgrade.** Version 2.1.153 made background agents keep their permission grants across upgrades. It also made them appear under the name "Claude Code" in Privacy & Security, which is the entry to look for. This change was specific to macOS.

**The version number is not moving, so none of these changes arrived.** The update itself may be failing. Starting with 2.1.153, Claude Code showed a one-time notice when an npm global install could not auto-update, and `/doctor` listed the fixes. From the shell, `claude doctor` began showing the result of the last update attempt in that same release:

```bash
claude --version
claude doctor
```